**When the loop edits a temporary copy**

Sometimes hill-climbing a Claude-powered app happens on a temporary copy of a prompt or skill file. The round's diff should still be made against the original file, so that its hunks apply directly to the developer's repository. Paths inside a scratch area under `.claude/hillclimb/` do not belong in it. An artifact with no earlier version is a separate case and is diffed against `/dev/null`. The diff is saved as `vN/change.patch`, where N is the round.